# Troubleshooting: HTTP 400 from Claude Tag's Update Bundle Plugins endpoint

**Symptom.** A request that sets the Plugins of a Claude Tag Bundle through the Claude API's beta Update Bundle Plugins method comes back with status 400.

**First step.** Look at `error.details.error_code` in the response body, which is where this endpoint puts its specific code. The method can also return the Claude API's general HTTP errors, so not every failure is one of the cases below.

**`plugin_not_available`.** The `plugin_ids` array adds a Plugin that is not available to the organization. Compare the array with what the Bundle held before and inspect the new entries. Each one has to be an identifier starting with `plugin_`, and each has to be available to your organization.

**`plugin_limit_exceeded`.** The update adds an entry, and the resulting list would have more distinct entries than the limit of 200. Both conditions matter, because the limit applies when the update adds something. Shorten the list to 200 distinct entries or fewer.

**A Bundle managed in claude.ai.** Some Bundles are managed in claude.ai, and an API update of such a Bundle returns 400. Editing `plugin_ids` does not address this cause, because it depends on the Bundle and not on the list.

**The remaining 400 codes.** Four more values can appear with this status:

- `bundle_attachment_not_supported`
- `bundle_on_call`
- `cmek_not_ruled_out`
- `cmek_operation_unsupported`

Together with `plugin_limit_exceeded` and `plugin_not_available`, these make six error codes that the endpoint pairs with HTTP 400.